**Message reference: download failures in Claude Desktop on 3P**

Claude Desktop on third-party (3P) depends on two downloaded components: the VM workspace bundle and the Claude CLI binary, also described as the agent helper. The app gets them from `downloads.claude.ai` any time a device doesn't have the versions that the app needs. The wording of an error tells you which component is affected.

**Messages about the workspace**

These headlines appear when the workspace download fails or when the downloaded file doesn't pass verification:

- **Couldn't download Claude's workspace**
- **Failed to start Claude's workspace**

The download error is printed under the headline. It can begin, for example, with any of these:

- "Claude's workspace download was not the expected file"
- "Claude's workspace download could not be unpacked on this computer"
- "Checksum mismatch"
- "Download failed"
- "Request error"

**Messages about the Claude CLI binary**

On a device with no earlier version of the binary, a failed download stops sessions in the Claude tab from starting. The user sees one of the following:

- **Couldn't download Claude Code**
- **Couldn't install Claude Code**
- "Host Claude Code binary not available. Check that the download completed."

All three name Claude Code, and all three refer to the Claude CLI binary.

**An exception for Linux**

A Linux device that was set up with the offline package can show these messages for another reason: a file in the package is damaged. On such a device, consider repairing the offline package.